**Which call shows what members told Claude to do?**

For a Claude Enterprise organization, the saved instructions of current members can be retrieved through the Claude Compliance API. Check two conditions first. The organization has to be a Claude Enterprise organization, since no other kind is served. The Compliance Access Key has to include `read:compliance_user_data`; holding `read:compliance_org_data` alone ends in 403 Forbidden. With both in place, call the user preferences endpoint, which is in beta: `GET /v1/compliance/organizations/{org_uuid}/user_preferences`.